**Q: I already have a working stdio MCP server. Am I right that turning it into an MCPB doesn't mean rewriting my tools?**

A: You're right. According to the build-mcpb skill in Anthropic's mcp-server-dev plugin, the code in an MCPB bundle (a local server packaged with its runtime) is a standard local stdio MCP server, with nothing MCPB-specific in its tool logic. The only difference is packaging.

At run time the host reads `manifest.json` from the bundle, launches the command in `server.mcp_config.command` as a stdio MCP server, and pipes messages to it. From your code's point of view, that is identical to running as an ordinary local stdio server.